**Briefing: the Vals plugin**

Vals is a plugin listed in the Claude marketplace at claude.com/marketplace/plugins/vals. Its maker is Val Town, and the listing states its purpose in one sentence: "Build and deploy on Val Town." The name Val Town therefore appears in two roles, as the maker of the plugin and as the platform on which the building and deploying take place.

According to Val Town's description, the plugin is a bundle with two parts. The first part is the Val Town MCP server, where MCP stands for Model Context Protocol. The second part is a set of skills for the Val Town platform, which the listing calls "platform skills."

The listing names eight areas that these platform skills cover:

1. HTTP vals
2. cron/intervals
3. SQLite
4. email
5. OAuth
6. React UI
7. third-party integrations
8. templates

Because the server and the skills are packaged together, Vals is a single marketplace entry for both. A person who looks for the Val Town MCP server in the Claude marketplace finds it inside the Vals plugin, alongside the skills for these eight areas.